**Comparing the Three Switches for Claude Code's Screen Reader Mode**

Claude Code's terminal can present its output as plain labeled lines, a display that belongs to its screen reader mode. The mode is built for people who use screen readers, software that reads on-screen text aloud or sends it to a braille display. It can be activated by a flag, by an environment variable or by a setting. All three lead to the same mode, and they differ in where the instruction is written and what form it takes.

| Switch | Where it goes | Exact text | Value |
|---|---|---|---|
| Command-line flag | After the `claude` command | `claude --ax-screen-reader` | None shown |
| Environment variable | The environment | `CLAUDE_AX_SCREEN_READER=1` | `1` |
| Setting | Claude Code settings | `"axScreenReader": true` | `true` |

The flag is part of the command itself: typing `claude --ax-screen-reader` runs Claude Code with the mode turned on. The environment variable moves the choice out of the command, since setting `CLAUDE_AX_SCREEN_READER=1` is what activates the mode. With the third option, the choice is recorded in configuration, where adding `"axScreenReader": true` to the Claude Code settings enables it.

A user who prefers typing the option would reach for the flag, one who manages environment variables could use the variable, and one who keeps preferences in settings could add the entry. In each case the terminal switches to plain labeled lines.